Deciding whether a paused Claude Managed Agents tool call may proceed is left to the developer's code, which can prompt a human or evaluate a rule. The safe arrangement in Go treats refusal as the starting value, so that only an approval changes the outcome, and unattended runs end in denial. This logic can sit in a hand-written helper such as `approve`, which takes the beta SDK's stream union event.

```go
func approve(e anthropic.BetaManagedAgentsStreamSessionEventsUnion) bool {
    return false // unattended: deny; otherwise ask a person or apply a rule
}
```

```go
result := anthropic.BetaManagedAgentsUserToolConfirmationEventParamsResultDeny
if approve(current) {
    result = anthropic.BetaManagedAgentsUserToolConfirmationEventParamsResultAllow
}
```